# Letter to a colleague starting on Claude Platform: who owns what

Hi Priya,

You asked what to settle before you open an editor. The models are the ones you already know from claude.ai and Claude Code; Claude Platform makes them callable from your own programs. The open question is who runs the agent loop, meaning the cycle in which a model asks for a tool, the tool runs, and the result goes back.

Think of it as three chores and ask who does each one.

**Running the loop.** On the Messages API, which is direct access to Claude models, you write the tool loop. With Claude Managed Agents, a prebuilt agent harness on managed infrastructure, Anthropic runs that loop and also handles multiagent orchestration.

**Remembering.** The Messages API leaves conversation history to you. Managed Agents has sessions, and a session holds on to history and files on your behalf.

**Providing a sandbox.** A sandbox is the isolated environment an agent works in. Messages API users bring their own. Managed Agents offers two choices: a Linux container that Anthropic hosts, or a sandbox that you self-host.

Here is how I would split your two tickets. The button that rewrites one paragraph of release notes needs a single-turn response, so put it on the Messages API. I would say the same if you wanted low-level control over each step and accepted all three chores as the price. The agent that works through a backlog of dependency upgrades is complex and long-running, which is the kind of job Managed Agents is best for.

Send me your sketch on Thursday.

Daniel